**Q: As I understand crm-autopilot's log-call example, creating a new contact gets announced first, but the call record is simply written because I asked for it. Is that accurate?**

Yes. The log-call example for crm-autopilot, a skill in Anthropic's small-business plugin, has a step called the approval gate, and it treats the two HubSpot writes differently. The new contact's creation is announced before writing: the user is told that the sample attendee, Ben Rivera, isn't in HubSpot and that his contact is being created and associated to the Acme Q2 Expansion deal. The call activity itself is written inline, because the user explicitly asked to "log this call". Earlier in the flow, the user had also confirmed which meeting was being logged.